**Get and Update Bundle Plugins (Claude Tag API, beta)**

Get Bundle Plugins and Update Bundle Plugins share one path in the beta Claude Tag API. `GET` returns the identifiers of the Plugins that a Bundle holds, and `POST` replaces them.

```
GET  /v1/organizations/claude_tag/bundles/{bundle_id}/plugins
POST /v1/organizations/claude_tag/bundles/{bundle_id}/plugins
```

In the `POST` body, `plugin_ids` replaces the entire list. Null or an empty list clears it, and omitting the field changes nothing. Any Plugin being added has to be available to the organization, while a Plugin that the Bundle already holds can always be kept.